**Q: When I check a proof, how do I catch a formula that's being used outside the setting where it was proved?**

The math-olympiad plugin in anthropics/claude-plugins-official has a check for this in its verifier_patterns.md reference: Pattern 23, "Formula's scope never stated". For every identity a proof uses, the verifier asks whether it was proved for the general case or for a special case that the author silently generalized.

Running it takes three steps. Trace the identity back to where it was first introduced. Note the standing assumptions in force there. Then check that those assumptions still hold at the point of use. Like the other patterns in that reference, it is a mental check meant for a verifier with no tools, only reasoning.